Claude Tag credit was on offer when Anthropic published "How healthcare organizations use Claude Tag" on September 14, 2026. The article said that Enterprise organizations that activated Claude Tag (the beta product that brings Claude into Slack as a teammate) and linked it to GitHub received $25,000 in credit. Team organizations with 10+ seats received $2,500. The credits were set to expire October 1, 2026.